Kofi has been typing only "review this NDA," and he wants something he can verify line by line. In a Claude project holding his playbook, he attaches the counterparty's draft and spells out the form he wants:

- **Recommendation first:** sign as is, sign with changes, or escalate.
- **For each playbook position:** the clause quoted with its section number, whether it meets the position, and a risk rating of high, medium, or low.
- **For each deviation:** the fallback wording and one plain-English line for the deal team.
- **Where nothing addresses a position:** "no clause found," plus the sections Claude read.
- **At the close:** what needs a lawyer's decision, then sources and assumptions.

Sources let Kofi trace each point, and assumptions show where Claude may be missing context.